**`email` filter on List Users**

`email` is an optional string query parameter of `GET /v1/organizations/users`, the Claude API's beta List Users endpoint. It filters the organization's members by user email, and its value must be in email format. The following request looks for the member with the address `user@example.com`:

```bash
curl -G https://api.anthropic.com/v1/organizations/users \
    --data-urlencode 'email=user@example.com' \
    -H 'anthropic-version: 2026-10-21' \
    -H "Authorization: Bearer $ANTHROPIC_API_KEY"
```